Developers at a retail chain already run an internal command-line tool that fetches a credential for the company's model proxy. Kenji, who manages their laptops, would like the desktop Claude app to get its credential from that tooling so that nobody pastes values by hand.

A credential helper does this in Claude Desktop on third-party (3P) when the inference provider is a self-hosted LLM gateway. The helper, set as `inferenceCredentialHelper`, is an executable that prints the gateway credential to stdout at runtime. It is the choice for organizations that already have tooling that obtains such a credential.

Kenji needs an executable that calls the existing tool and prints the result. In **Developer > Configure Third-Party Inference…**, he sets **Credential kind** to **Helper script** in the **Gateway credentials** card and enters the absolute path to the executable in the **Helper script** field.